Claude Opus 5.6 and Claude Sonnet 5.6 get a default summarization prompt for on-demand compaction (Claude API beta `compact-2026-09-04`) that addresses protected values. It tells Claude to omit any value that the system prompt or system messages say not to reveal and to retain the rule guarding each one, while allowing the summary to include what the user shared. Custom `instructions` replace that default, so repeat these directions in your own text. Confidential values can appear in a summary anyway, so keep summaries away from end users.